# How to write allowlist entries for Claude Code marketplaces

`strictKnownMarketplaces` is the administrator allowlist for Claude Code plugin marketplaces. Each entry is a marketplace source, the object describing where a `marketplace.json` is fetched from.

**1. Find out which source type each marketplace has.** `claude plugin marketplace add` picks the type from its input. The shorthands `owner/repo`, `owner/repo@ref`, and `owner/repo#ref` become `github`. A path to a `.json` file becomes `file`, and a path to a directory becomes `directory`; both of those carry a `path` field.

**2. Allow GitHub repositories.** A `github` entry permits a source with the same `repo`, `ref`, and `path`. To cover one owner's repositories, use the wildcard:

```json
{ "source": "github", "repo": "acme/*" }
```

The `owner/*` form is not usable for registering a marketplace: `marketplace add` rejects it, and `extraKnownMarketplaces` takes it literally, so the clone fails.

**3. Allow other exact locations.** A `git` entry needs the URL, `ref`, and `path` to agree. A `url` entry compares the URL. `file` and `directory` entries compare the path:

```json
{ "source": "directory", "path": "/opt/acme/marketplace" }
```

**4. Use a pattern type when exact entries are too narrow.** A `hostPattern` entry, with its `hostPattern` field, permits `github`, `git`, and `url` sources whose host matches. A `pathPattern` entry, with its `pathPattern` field, permits `file` and `directory` sources whose `path` matches. Neither covers the other's group, so a policy spanning remote and local marketplaces by pattern needs both. Placed in the `blockedMarketplaces` blocklist, the same two types block the sources they match.